**Marketplace auto-update defaults in Code sessions**

Auto-update is a per-marketplace setting that decides whether Claude Code updates a marketplace's plugins in Code sessions of Claude Desktop on third-party (3P). It is on by default for most of Anthropic's marketplaces and for Anthropic's list of plugins. In version 20.24353.0 or later, it is also on by default for marketplaces in Claude Code's managed settings, unless their `ref` is a full commit SHA. Other marketplaces have it off by default. A user can turn it on, and so can Claude Code's managed settings or the settings of a repository that the user trusts.